Even a request that never mentions thinking gets it on Claude Opus 5.5, Claude Opus 5.6 and Claude Sonnet 5.6, because these models always think. Lowering the effort does not unlock an off switch: `{ type: "disabled" }` draws a 400 at every effort, and so does a thinking budget. A Ruby SDK developer who likes explicit code can spell out the same behavior as omission by passing `thinking: { type: "adaptive" }`.